Suppose an agent on the Claude API works through several subtasks in sequence although none depends on another's result. The wait shrinks if those subtasks run at the same time, with model and effort chosen separately for each. This is done with parallel subagents, one of the agent-loop efficiency levers. Expect that spending may go up: context is read once per subagent, and a prompt cache isn't shared among requests that are sent together.